The Legacy version is the **Claude Tag version** setting that can remain in effect for organizations that used the earlier Claude in Slack app. In a Slack channel still on Legacy, Claude Tag doesn't answer `@Claude` mentions. What the sender gets is the first match in this order: no reply in a Slack Connect channel, a notice that Claude can't respond in a channel shared across workspaces in an Enterprise Grid, the guest notice in a channel that includes a guest (unless that channel's guest setting is **Full access**), and the retirement notice in any other channel.